**Four kinds of content draw down the allowance**

Thinking, tool calls, tool results and text all consume tokens while a supported model such as `claude-sonnet-5-6` works through an agentic loop on the Claude API. A developer who wants one advisory figure covering those four kinds of content, independent of how large each request body is, can set a task budget. It goes in `output_config` as `task_budget`, a beta feature enabled by the header `task-budgets-2026-03-13`. Its countdown follows the content the model sees, so payload size is the wrong number to compare it with.